**Q: I'm new to administering Claude Enterprise. Our finance auditor wants to look at how billing is set up, and I'm nervous he'll click something by accident. Is there a look-but-don't-touch option?**

There is. Create a custom role, which is a set of permissions assigned to a group, and on its Permissions tab set Billing to "Can view." That level shows him the same pages and settings as someone who can manage the area, but every control is disabled or shown as read-only.

"Can view" is meant for compliance reviewers, finance auditors, security teams, or anyone else who needs to see the configuration without changing it. For it to apply, his role must be set to "Custom," and he must be in a group assigned to that custom role.